Every Friday, the developer of a podcast show-notes generator makes a throwaway copy of the production agent to test a shorter system prompt. The copies pile up, because agents in Claude Managed Agents have no delete operation and archiving is permanent.

No copy is needed. An agent is the stored, versioned configuration, and a session is one stateful interaction with it. The `agent_with_overrides` form replaces fields for a single session at creation. In the Python SDK:

```python
session = client.beta.sessions.create(
    agent={
        "type": "agent_with_overrides",
        "id": agent.id,
        "system": "Write show notes in five bullet points.",
    },
    environment_id=environment_id,
)
```

Such an override is session-local. The agent resource keeps its original prompt, no new agent version appears, and other sessions that reference the agent inherit its stored values. An overriding value replaces the field in full rather than merging with it.